# Before and after: a page-generation request rebuilt for Claude Sonnet 5

**Before.** A marketing tool sent the brief "Make a modern product page" and set `top_p` and `top_k` on the request. On Claude Sonnet 5 the call fails with a 400 error, as it would with `temperature`. This limit is new to the Sonnet class, and all three parameters have to go.

**After, system prompt.** With the parameters removed, the prompt shapes the result. This directive steers Claude Sonnet 5 away from the generic aesthetic that users call "AI slop":

```text
<frontend_aesthetics>
NEVER use generic AI-generated aesthetics like overused font families (Inter, Roboto, Arial, system fonts), cliched color schemes (particularly purple gradients on white or dark backgrounds), predictable layouts and component patterns, and cookie-cutter design that lacks context-specific character. Use unique fonts, cohesive colors and themes, and animations for effects and micro-interactions.
</frontend_aesthetics>
```

**After, brief.** The tool now sends exact values:

```text
Design a desktop landing page for a supplement brand.
Structure: hero section, benefit grid with three or four blocks, ingredients section, and finally a CTA.
Use 4px corner radius consistently across cards, buttons, inputs, and media frames.
Buttons: subtle hover changes using transition: all 160ms ease out.
Set the small sub texts in Alumni Sans SC.
Color palette should stay within this range:
#E9ECEC, #C9D2D4, #8C9A9E, #44545B, #11171B.
```

**Why the rewrite works.** The old brief was open-ended, which lets Claude Sonnet 5 fall back on its default look. The model follows explicit specs precisely, so the radius, transition, font, section order, and five colors replace that default. The two prompts do different jobs. The directive names patterns to avoid on any page, such as predictable layouts and purple gradients, while the brief states what this particular page must be.